# Questions and Answers: Renaming a User Profile on Google Cloud (Anthropic Managed)

**What is being renamed?**
A user profile is the Claude API's record of an entity that a platform serves. The Update User Profile endpoint edits it, and `name` is one of its optional body parameters.

**Where does the request go?**
On Google Cloud (Anthropic managed), the POST goes to `claude.googleapis.com`, with the project in the path ahead of `locations/global/claudeOrganization/invoke`:

```bash
curl https://claude.googleapis.com/v1/projects/$ANTHROPIC_GOOGLE_CLOUD_PROJECT/locations/global/claudeOrganization/invoke/v1/user_profiles/$USER_PROFILE_ID \
    -H 'Content-Type: application/json' \
    -H 'anthropic-version: 2026-10-21' \
    -H "Authorization: Bearer $(gcloud auth application-default print-access-token)" \
    -d '{"name": "Example User"}'
```

**How is the call authenticated?**
The bearer token in the `Authorization` header is the output of `gcloud auth application-default print-access-token`.

**What goes in `USER_PROFILE_ID`?**
It holds the `user_profile_id` path parameter, the string ID of the profile being updated. Such IDs start with `uprof_`, as in `uprof_011CZkZCu8hGbp5mYRQgUmz9`.

**How long may the new name be?**
The string needs at least 1 character and no more than 255. When `name` is in the body it replaces the stored name, and when it's absent the stored name remains.

**Does the rename disturb anything else on the profile?**
It doesn't. The endpoint changes the fields that are sent and leaves the others as they are, so the access type, metadata and external user details keep their values after the command above.